**Moving from solo Claude Opus 5.5 to Haiku subagents: what's the trade, with error bars?**

Anthropic's 134-task coding benchmark on Claude Managed Agents (October 21 to 23, 2026) compared Claude Haiku 5.5 subagents against Claude Opus 5.5 alone at `medium` effort. With a delegation prompt for the orchestrator, cost fell 32% (95% interval 29% to 35%) and passes fell 4.2 percentage points (1.3 to 7.1). Without that prompt, cost fell 30% (27% to 33%) and passes fell 3.3 points (0.8 to 5.8). Those costs use list prices and 5-minute prompt caching, and price each request on its own prompt length. They omit session runtime and the evaluation's extra check on tool calls. Counting that check lowers the saving with the prompt to 27% (25% to 30%).